**New here. I want two notifications from Claude Managed Agents: one when grading happens and one when somebody renames a session. Do those exist?**

Both exist as webhook types. `session.outcome_evaluation_ended` fires when the outcome grader finishes one iteration. Read it as "one iteration is done", since it is sent per iteration. `session.updated` fires when session properties change, such as the name or the configuration, which covers your rename case.

Subscribe to both in the Console under Manage -> Webhooks, because an endpoint receives only the types it is subscribed to. Use the webhook names exactly: `span.outcome_evaluation_end` is an SSE event type from a separate namespace and does not belong in a webhook handler. Ordering is not guaranteed either, so `session.status_idled` may arrive before `session.outcome_evaluation_ended`.